Months ago, an IT administrator named Gareth created an OAuth client by hand and entered its ID into his team's in-house MCP (Model Context Protocol) client. The MCP server now points to a different authorization server, and the client keeps quietly sending the old ID. Gareth asks the client's maintainer what ought to happen.

Gareth's credentials are pre-registered, meaning static credentials set up in advance, and these are inherently specific to one authorization server. The MCP specification, version `2026-07-28`, addresses the mismatch directly. If the authorization server indicated by protected resource metadata no longer matches the one the credentials were registered with, the client SHOULD surface an error rather than silently attempting to use mismatched credentials.

The maintainer adds a comparison against the `issuer` identifier stored with the credentials and shows an error on mismatch. Gareth then registers a client with the new authorization server.